In a bike-repair chat widget on Claude Haiku 5.5, reasoning is turned off to keep replies direct. The developer adds a rule that raises how hard the model works when a question looks tricky, partway through the conversation, and the Claude API answers with a 400.

Two limits on `thinking: {type: "disabled"}` are involved. Claude Haiku 5.5 accepts it when `effort` is `high` or below and returns a 400 when `effort` is `xhigh` or `max`. Separately, a per-message effort change returns a 400 whenever thinking is off.

With thinking disabled, the widget therefore picks one effort level of `high` or lower and keeps it for all messages:

```json
{
  "thinking": {"type": "disabled"},
  "output_config": {"effort": "high"}
}
```

A rule that changes effort from message to message cannot be combined with thinking off on this model.